Extended thinking is the Claude capability for complex reasoning tasks that don't require recent info from the web. It allows Claude to explore multiple angles before reaching a conclusion. Solving a mathematical problem or debugging code are examples. A query that depends on up-to-date details from the web is a better match for Claude's web search or research features.